While turning the backup test into a script for a dog-walking marketplace, a junior developer starts hunting for the database user and name so that he can type them over every dollar-sign variable. The marketplace runs self-hosted Claude Managed Agents on Docker Compose.

That substitution shouldn't be made. The `postgres` container sets `$POSTGRES_USER` and `$POSTGRES_DB`, so both stay exactly as written in commands such as the load step:

```bash
age -d -i cma-backup.agekey cma_server-<old-version>.dump.age \
 | docker compose exec -T postgres sh -c 'pg_restore -U "$POSTGRES_USER" -d "${POSTGRES_DB}_restored" --no-owner --exit-on-error'
```

The values that he does replace are the file names: `cma_server-<old-version>.dump.age` becomes the path of the backup, and `cma-backup.agekey` becomes the path of its backup key. The same rule covers the commands that create and later drop the `${POSTGRES_DB}_restored` test database.